Jonas, a freelance developer, already had working code that followed the activity of a whole piece of work on the Claude API. To follow a single strand inside it, he copied the URL pattern and inserted the strand's ID, then noticed that his path did not match the documented one.

The two streaming paths in the Claude API beta end differently. A session's events stream from a path ending in `/events/stream`, while a session thread's events stream from a path ending in just `/stream`:

```
GET /v1/sessions/{session_id}/events/stream                Stream Events
GET /v1/sessions/{session_id}/threads/{thread_id}/stream   Stream Session Thread Events
GET /v1/sessions/{session_id}/threads/{thread_id}/events   List Session Thread Events
```

The placeholders `{session_id}` and `{thread_id}` are the IDs of the session and of the thread within it. Jonas fixes his code by placing `/stream` directly after the thread ID. The `/events` segment appears in the thread path when he lists the thread's events.